**Worked example: one Claude.ai chat, read from the activity feed**

Priya uses a Claude.ai chat to plan a product launch. The Claude Compliance API endpoint `GET /v1/compliance/activities` has an activity type for each of her steps.

1. A sync source, which brings external content into Claude chats, is connected: `claude_chat_sync_source_created`.
2. Priya starts the conversation: `claude_chat_created`.
3. She renames it. A name, like the model, is chat metadata, so the type is `claude_chat_updated`.
4. She changes the conversation's settings: `claude_chat_settings_updated`.
5. A tag value is set on the chat: `claude_chat_tags_updated`.
6. A colleague tries to open the conversation and is denied: `claude_chat_access_failed`. A user viewing the conversation is recorded as `claude_chat_viewed`.
7. Priya shares a snapshot of the chat: `claude_chat_snapshot_created`.
8. Someone looks at the snapshot: `claude_chat_snapshot_viewed`. This type covers authenticated views and public, unauthenticated views alike.
9. After the launch she unshares the snapshot: `claude_chat_snapshot_deleted`.
10. A first request to delete the conversation fails, giving `claude_chat_deletion_failed`. The second succeeds, giving `claude_chat_deleted`.
11. The sync source is reconfigured and later disconnected: `claude_chat_sync_source_updated`, then `claude_chat_sync_source_deleted`.

Steps 6 and 8 show that a conversation and its snapshot are tracked under different types. To see only the snapshot activities, filter on the three snapshot types:

```http
GET /v1/compliance/activities?activity_types[]=claude_chat_snapshot_created&activity_types[]=claude_chat_snapshot_viewed&activity_types[]=claude_chat_snapshot_deleted
```

A page of results can hold fewer than `limit` activities while `has_more` is `true`, so paging continues until `has_more` is `false`.